**`ListTeams` (Zoom Revenue Accelerator API)**

`ListTeams` is the operation ID for `GET /zra/teams`, which lists account teams in the Zoom Revenue Accelerator API. An older call for the same purpose, `GET /iq/teams` (`ListAccountTeamsDeprecated`), is marked Deprecated and is the only deprecated operation among the 18 in the Teams tag. Apart from these two, every team operation uses the singular `/zra/team` path, as shown in the partner-built Zoom plugin's inventory in anthropics/knowledge-work-plugins.